Switching an application from one Claude model to another does not cost it access to Skills, because availability covers all models. A team comparing models for a spreadsheet or presentation task therefore does not need to filter candidates by whether they support the feature. The feature in question is Agent Skills, the modular capabilities that bundle instructions and resources and load on demand. Platform is a separate check, since a cloud platform may have its own hosting or endpoint limits.